**Does AI Fluency for students have me set anything up for studying, or is it all theory?**

You learn to configure two things in this Claude Academy course: an AI learning partner and a living learning journal. Both are meant to enhance your learning rather than replace it. That goal matches the course's wider distinction between having AI do work for you and using AI to genuinely learn. Access to an AI chat tool is recommended for hands-on practice. The examples use Claude.ai, although any chatbot will work.